**Q: We get contracts in batches and do a regulatory check every week. I assume Claude can take on multi-document jobs and recurring ones, and keep our precedents around. Is that correct?**

A: Yes. Anthropic's article "Claude for the legal industry" says its legal connectors and plugins are available in Claude Cowork for work that spans many documents. Its examples are triaging a batch of contracts, clearing a product feature for launch, and drafting a note on regulatory developments for the board. Scheduled tasks can automate recurring work such as weekly regulatory update sweeps or intake triage. For continuity, Projects give matter teams a persistent workspace where precedents and prior drafts are retained across every conversation.